A user turns a Claude Code plugin off in `~/.claude/settings.json`, yet the plugin keeps loading. The explanation is that a different settings source has switched it back on. One such source is the organization's managed settings, the policy that administrators deliver to each machine. There, an entry that force-enables the plugin overrides the user's choice, and that entry sits under the `enabledPlugins` key.